**Can any organization call the Claude API's RBAC group endpoints?**

I'm new to the admin side of things. I assumed that anyone with an API key could rename groups with `POST /v1/organizations/rbac_groups/{rbac_group_id}`. Is that right?

**Answer:** No. Only Claude Enterprise organizations have access to the RBAC Groups API. That limit covers Update RBAC Group, the rename endpoint you mention, along with the rest of the RBAC Groups API. Before you write a renaming script, confirm that your organization is a Claude Enterprise organization. Even on Claude Enterprise, the endpoint can't modify groups provisioned by an identity provider (source type `"scim"`).